**Checking Bundle-related IDs before building a Claude Tag path**

To catch swapped values when assembling a path for the Claude Tag API (beta, Claude Enterprise organizations only), compare each value's opening characters with its slot. A domain entry's `id` goes in `{domain_id}` and starts with `apr_`. A Bundle credential's `id` goes in `{credential_id}` and starts with `apc_`, only one letter different. The `id` of a Bundle target, which is what attaching a Bundle returns, fills `{target_id}` and starts with `btgt_`. The Bundle itself fills `{bundle_id}` with an ID beginning `capp_`.